**Q: Where do I link my GitHub Enterprise account to Claude so I can reach repositories on our GitHub Enterprise Server?**

There are two places, and the second is for Owners.

- **Repository picker:** on claude.ai/code, open the repository picker and select the connect option for your GitHub Enterprise Server (GHES) instance.
- **Git providers page (Owners):** go to the GitHub section of **Organization settings > Git providers** and click the **Connect** or **Add organization** button. Pick the GHES hostname in the **GitHub instance** dropdown, then click **Connect**.

You need this personal connection to add a GHES plugin marketplace from your claude.ai user settings. A missing one can also stop a Claude Code cloud session with "Authentication failed while accessing the repository". GHES support is available for Team and Enterprise plans.